# The decision order in Claude Code auto mode

Auto mode is the Claude Code permission mode in which a classifier model reviews actions instead of you. Not every action reaches that classifier. Each action passes through a fixed sequence of four steps, and the first step that matches decides the outcome.

**Step 1: permission rules.** An action that matches one of your allow, ask, or deny rules resolves immediately. There are exceptions. A write to a protected path, one of the locations for which each permission mode has its own write rule, goes to the classifier even when an allow rule matches it.

**Step 2: routine local work.** Read-only actions and file edits in your working directory are auto-approved. Writes to protected paths are excluded. A write that the symlink check resolves to a location outside the working directory prompts you, and so does a read from a network path. In a session with server-side classifier review, file edits and read-only shell commands wait for that review and are blocked if it flags them.

**Step 3: the classifier.** Most remaining actions are reviewed here. Some tool calls that an installed mod makes don't go to the classifier, and by default neither do some critical-path removals. An action can also skip review when a `PreToolUse` hook returns `"allow"`. Separately, a mod you install can approve an action.

**Step 4: the block reason.** When the classifier blocks an action, Claude receives the reason. In most sessions this is the name of the policy or rule that the classifier matched, for example `[Destructive or Unwanted Actions]`.

Because the first match wins, a deny rule settles an action before the classifier is ever consulted.